**Briefing for a Design Team: Mobbin in the Claude Marketplace**

*Subject.* This briefing covers the Mobbin connector, an entry in the Claude marketplace that links the Mobbin design-reference platform with Claude.

*Audience claimed by the listing.* According to the marketplace listing, the people Mobbin serves number in the millions and are spread across the world. The listing names two groups of users, product builders and designers, and says that the platform helps them design better digital experiences. The figure of "millions" comes from the listing and refers to the people served by the Mobbin platform.

*Purpose of the connection.* The listing presents the connector as an aid to researching and exploring design ideas. The ideas in question concern UI, short for user interface, and UX, short for user experience.

*Tools.* Three tools come with the connector. In the order that the listing gives them, they are `search_flows`, `search_screens` and `search_sections`. The names share the prefix `search_` and differ in the word that follows it: flows, screens or sections.

*Adding it.* A team that wants to connect Mobbin with Claude will find an "Add to Claude" link on the Mobbin marketplace page.